**How do I keep a customer-facing agent apart from our internal automation?**

Both run on Claude Managed Agents, and we trust the first one much less.

**Answer:** Give them separate workspaces, and limit each workload to exactly one. Managed Agents (beta) offers two ways to confine the access:

- **Preferred:** a Workload Identity Federation rule enabled only in that workspace.
- **Otherwise:** an API key scoped to that workspace.

Avoid credentials that span workspaces. A workload with access to several workspaces can act in any of them, which defeats the separation.

One platform differs. On Claude Models on Google Cloud (Anthropic managed), an IAM role applies to every workspace in the Google Cloud project, so workloads with different trust levels belong in separate Google Cloud projects.